**How do I change the metadata on a self-hosted work item without overwriting all of it?**

*I have a work item in a self-hosted environment and want to tag it with one more value. Which Claude API call does that?*

Use the beta Update Work Item endpoint: `POST /v1/environments/{environment_id}/work/{work_id}`. It updates the work item's metadata with merge semantics, meaning that what you send is combined with the metadata already stored, so your new tag doesn't wipe out the others.

The URL carries two path parameters, both strings: `environment_id` identifies the environment, and `work_id` identifies the work item inside it. A work item is a unit of work in a self-hosted environment. Note that the HTTP method is `POST`, even though the operation is an update.